**Q: We deleted some sessions a while ago, but their files are still on the cluster and we occasionally grab things from them. Are they safe through an upgrade of self-hosted Claude Managed Agents from 0.16.0?**

Don't count on it. On Kubernetes, upgrading from 0.16.0 or earlier can permanently delete the `/workspace` volumes that belong to deleted sessions. The same risk covers sessions that were lost in a restore.

Because the deletion is permanent, the timing of your copy matters. Go through those volumes and copy out any file you need while the old release is still running, before you switch to the new one.